**Core Maintainer in MCP: requirements and appointment**

Core Maintainer is the project-wide technical leadership role in the Model Context Protocol (MCP) project, and it is reached by invitation after sustained contribution as a Maintainer. Candidates need six or more months as a Maintainer or in equivalent standing, demonstrated judgment on project-wide decisions, and trust across organizations. There are two routes in: nomination by a majority of Core Maintainers followed by approval from Lead Maintainers, or direct appointment by Lead Maintainers. Removal from the role is also up to Lead Maintainers.